Client tools in the Claude API are tools that run in the developer's application, and they come in two forms. User-defined tools have a schema that the developer writes. Other client tools, such as `bash` and `text_editor`, have schemas defined by Anthropic. In both forms, Claude only returns the call, and the application has to perform the operation and send back the result.